**Decision guide: which follow-up to send Claude after defining a workflow improvement**

In the Claude.ai workflow improvement planner for nonprofits, you complete a planning template and return it to Claude. The next prompt depends on what you need.

**You want to know what Claude can improve.** Ask for solution recommendations. Have Claude review your responses and explain four things: how it can address the challenges you outlined, which Claude features would be most valuable (Extended Thinking, file creation, MCP connections), a practical step-by-step workflow, and any templates or examples you will need.

**You have a defined improvement and want to put it in place.** Ask for implementation materials: example prompts to use, template files, the specific MCP connections to set up, and a step-by-step guide to follow during setup.

**The proposed solution is beyond your means.** Ask Claude to refine it for your constraints. You might say that only free tools are available, that nobody on staff has technical expertise, or that the person running the process has limited AI experience, and request a simpler, more accessible version.

**Your process depends on Google tools.** This case calls for action before any of the prompts above. MCP connections link Claude to outside systems. If the workflow pulls data from Google Drive, coordinates through Gmail, or checks Google Calendar, enable those connections before working with Claude on solutions. Claude can then design workflows that access those systems directly and don't rely on manual file exports. The MCP directory shows which connections are available for nonprofit tools.